Spotify's co-CEOs had prototypes in the company's internal prototype app store at the time of Niklas Gustavsson's Office Hours interview with Boris Cherny. Asked who builds prototypes at Spotify, Gustavsson, the Chief Architect and VP of Engineering, answered that everyone does, up to the co-CEOs. He said several senior executives had built good prototypes of ideas that their engineering teams were too focused on other work to build. In his view, this lets an idea be tested in a day instead of weeks or months.